Access to workspaces and Brand Kits from Claude is matched by four tool names on a Claude marketplace listing. Brand Kits appear in `list_brand_kits`, `get_brand_kit` and `list_brand_kit_competitors`, while workspaces appear in `list_workspaces`. Personas and topics each have a tool as well, called `list_personas` and `list_topics`. These six are half of the twelve tools listed for the AirOps plugin.